One-at-a-time handling of `agent.custom_tool_use` events in a Claude Managed Agents (beta) client has two consequences when a call needs approval. Other tool calls wait for as long as a person takes to approve the current one. The call under review can also close during that wait, for example after an interrupt or when the server archives the thread that made it. A client built this way still runs the tool once approval comes, even though the call has closed.